Reusing a big, deeply detailed schema from another system raises two questions for a Claude API request. Will it be accepted? Structured outputs support standard JSON Schema, provided the schema respects the platform's JSON Schema limitations and complexity limits. Will it slow things down? It can, because a schema sent as a JSON output format in `output_config.format` is compiled by the API ahead of Claude's run. That compilation step is where a large schema may add latency.